A firmware engineer named Tomas is writing a tiny Model Context Protocol (MCP) client by hand. He wants to ask a server which tools it offers, and to save bytes he planned to send only a method name.

That message would be incomplete. The request he needs is `ListToolsRequest`, and the MCP 2026-07-28 schema gives it four required fields:

```ts
interface ListToolsRequest {
  jsonrpc: "2.0";
  id: RequestId;
  params: PaginatedRequestParams;
  method: "tools/list";
}
```

None of the four is marked optional, so `params` has to be present along with `jsonrpc`, `id` and `method`. The type inherits from `PaginatedRequest`, which supplies `jsonrpc`, `id` and `params`, while `ListToolsRequest` overrides `method` with the fixed string `"tools/list"`. Tomas should therefore send the version string `"2.0"`, a `RequestId`, that method name and a `PaginatedRequestParams` value.